When Claude can't verify an AWS KMS key added as a customer-managed encryption key (CMEK), one cause to rule out is a missing organization check in the key policy. The policy has to compare the encryption context with the Anthropic organization ID, supplied as a plain UUID (no `org_` at the start) inside square brackets:

```json
"StringEquals": {
  "kms:EncryptionContext:anthropic:org_uuid": ["<ORGANIZATION_UUID>"]
}
```

Verification passes only if this `kms:EncryptionContext:anthropic:org_uuid` condition stays in place.